An operations analyst at a museum wants to look back at an agent setup that her team archived last season, but her Terraform lookup by agent does not include it.

That is the default behavior of `find_one_by` in the `anthropic_beta_deployment` data source, part of the Anthropic Terraform provider (`anthropics/anthropic`, public beta). The data source reads Claude Managed Agents deployments, and its `include_archived` filter defaults to false, which excludes archived ones. The `status` filter does not help here: it accepts only `active` or `paused`, and omitting it matches both. The two filters cannot be combined, so she leaves `status` out and sets `include_archived` to true:

```hcl
data "anthropic_beta_deployment" "old_exhibit" {
  find_one_by = {
    agent_id         = var.agent_id
    include_archived = true
  }
}
```